**`inferenceModels` and US Amazon Bedrock sessions**

`inferenceModels` is the Claude Desktop setting where administrators of third-party deployments list the models they want. Leaving it unset hands the starting model to the app's default, and v19.39161.7 (2026-12-21) changed that default for one case. New Amazon Bedrock sessions in the US, where people sign in with AWS, began starting on Opus 5.6. Administrators who prefer to pick the models themselves list them in this setting.